**Q: I'm a bit nervous about calling someone based on an AI-built lead list. What counts as real evidence for the lead-finder skill in Anthropic's Small Business plugin?**

The skill requires every buying signal, meaning evidence that something is happening at a company right now, to carry a date and a source. Its scoring guide contrasts two cases. A bare "Expanding" is a rumor. "Filed a permit for a second location on Mar 14, county records" is a reason to call this week.

The skill also tells Claude never to invent a signal. The stated reason is that a prospect list with fabricated triggers destroys the owner's credibility on the first call, and the owner will never trust the skill again.